Before a team meeting, Aisha, who leads a marketing operations group, wants to show activity around the skills and artifacts her organization uses in Claude. So far her evidence is a handful of hallway comments. A colleague who writes Go offers to fetch real data.

Two organization analytics methods in the Anthropic Go SDK fit the job. For skills, `client.Organization.Analytics.Skills.List` accepts `anthropic.OrganizationAnalyticsSkillListParams`, calls GET `/v1/organizations/analytics/skills` and yields pages of `anthropic.AnalyticsSkillActivity`. For artifacts, `client.Organization.Analytics.Artifacts.List` accepts `anthropic.OrganizationAnalyticsArtifactListParams`, calls GET `/v1/organizations/analytics/artifacts` and yields pages of `anthropic.AnalyticsArtifactActivity`. Each method takes a context first and returns a `*pagination.PageCursor[...]` with an `error`.

```go
// skillQuery is an anthropic.OrganizationAnalyticsSkillListParams
skills, err := client.Organization.Analytics.Skills.List(ctx, skillQuery)

// artifactQuery is an anthropic.OrganizationAnalyticsArtifactListParams
artifacts, err := client.Organization.Analytics.Artifacts.List(ctx, artifactQuery)
```